**Lab notebook: interpreting a first load test against the Claude API**

*Setup.* The organization was created last week. The test client sent requests in two patterns, evenly spaced and in bursts, with the same total per minute.

*Observation 1: the bursts drew rate limit errors and the even pattern did not.* This fits how the Claude API limits rates. It uses a token bucket, in which capacity is replenished continuously up to the maximum, so no full allowance appears at the top of each minute. Enforcement can also happen over a shorter interval than the stated one. As an illustration, 60 requests per minute (RPM) might be applied as 1 request per second. The client should space its calls.

*Observation 2: our limits are lower than the standard published ones.* The Claude Console shows the Evaluation tier, where new organizations and those with limited usage history may start. Its reduced limits belong to Anthropic's fraud and abuse prevention while account history is established. They go up automatically as the organization accumulates usage history, so this week's ceiling should not be recorded as permanent.

*Observation 3: the capacity spreadsheet treats the published limit as promised throughput.* That column needs relabeling. The published figures are the standard limits for each usage tier, and they describe maximum allowed usage with no guaranteed minimum. Their purpose is to reduce unintentional overspend and to distribute resources fairly among users.

*Next steps.* Add pacing to the client, repeat the test after the limits rise, and request higher limits if the standard ones prove too low for launch traffic.